Priya leads a platform team at a logistics company, and in early January 2027 a colleague asked her whether Anthropic had released anything for routing coding sessions on the company's own machines through a gateway that holds the secrets. She checked the dates and found that it had. On December 18, 2026, Anthropic announced that the self-hosted Agent Proxy for Claude Code was available in beta. The proxy is a Linux program that an organization runs inside its network, between self-hosted Claude Code sessions and the services that those sessions call. Priya noted the word "beta" in her reply to the colleague, and she added the conditions: eligible Team and Enterprise organizations that run Claude Code on self-hosted runners, with Claude Tag set up.